Marisol's hand-written HTTP request to add a project label keeps coming back `404`, though she has checked the URL three times. A colleague in the same organization does the same thing with the `ant` CLI and it works.

The likely cause is a missing beta header. The Admin API for project tags is in beta for eligible Claude Enterprise organizations, and every request to its Add Project Tag Value endpoint (`POST /v1/organizations/apps/project_tag_keys/{project_tag_key_id}/values`) must include this line:

```
anthropic-beta: ce-project-tags-2026-10-09
```

The SDKs and the `ant` CLI send the header automatically, which explains her colleague's success. Raw HTTP calls such as Marisol's have to set it themselves, and a request that omits it returns `404`. The same `404` is returned to an organization that doesn't have access to project tags, so if adding the header changes nothing, access is the other thing to check.